**Disabling installed Claude Desktop extensions and preventing new ones**

An Enterprise plan owner can shut down the extensions members already have in Claude Desktop and close off further installs with a single choice, without deploying anything through MDM. After the change, existing extensions no longer work and none can be added. The choice is named "Block all desktop extensions" and sits under Organization settings > Plugins > Connectors. It is a beta control for Claude Desktop 4.29.0 or later, and it also stops the local servers that extensions would otherwise run.